**Offering CVP-backed security services or products to customers**

A company that wants to offer customers two security services built on its CVP access needs two separate approvals, because Anthropic approves every service or product individually. The order is fixed: the organization first gains approval for an access tier, then applies for each offering through the Verification Portal. Any offering approved under the Anthropic Cyber Defender Partner Addendum is then bound by the Anthropic Cyber Defender Program Requirements. The Cyber Verification Program (CVP) calls this customer-facing work external use.